**OpenTelemetry export for Claude surfaces**

OpenTelemetry export sends operational telemetry from Claude surfaces to an organization's observability stack. The telemetry covers usage patterns and performance, and on some surfaces it includes conversation content. In a Claude Enterprise rollout it answers "how it's running," which complements the Compliance API's "what was said." OpenTelemetry export is optional, and the Compliance API, not telemetry, is the record to rely on for content.